**Which tools can Claude use on `bedrock-runtime`? Mine needs a shell, file edits, and ideally URL fetching.**

The shell and file edits are covered, but Anthropic's web fetch tool is not. On Amazon Bedrock's `bedrock-runtime` endpoint (the `InvokeModel` and `Converse` APIs), Claude supports tool use, including these four tools:

- Bash tool
- Computer use tool
- Memory tool
- Text editor tool

The server-side tools are not supported on this endpoint: code execution, web search, web fetch and advisor. Your design can therefore use the Bash tool for commands and the Text editor tool for edits, but it can't include web fetch. The Bash tool and code execution are separate tools, and only the Bash tool is available here.